An entry format defined after a verifier release shipped is one that the release cannot reconstruct. This limit applies to Anthropic's open-source verifier for the beta transparency log of Access Transparency events, which proves inclusion by rebuilding each event's leaf (its log entry) and hashing it. The original format, leaf version `0x01`, works on any release. The format that adds the optional `user_profile_id` field, leaf version `0x02`, needs `axt-verify` `v0.2.0` or a later release.